A warning that the system prompt is empty, seen while working through Anthropic's agent-sdk-workshop, signals that `config.py` still has to be filled in. The message appears because one breakout deliberately leaves the prompt for the participant to write from scratch. It comes from the workshop runner when the unconfigured Freeform breakout is launched from the repo root with this command:

```bash
./workshop breakout freeform
```